**I'm new to the Claude Messages API. I added my tools to a request but never set `tool_choice`. Are they switched off until I do?**

No, they're usable already. The `tool_choice` parameter governs whether Claude may, must or can't call a tool, and its default depends on what else is in the request. Supply tools in the top-level `tools` parameter and the default is `auto`, under which Claude determines for itself whether to call one or answer directly. Send a request with no tools and the default is `none`, under which Claude can't call tools.

Your request is therefore running with `auto`, just as if you had written `{"type": "auto"}` yourself. You need to set the parameter only when you want a different option.